An allow domain entry left at its defaults in a Claude Tag Bundle permits `GET`, `HEAD`, and `OPTIONS` on port 443 and nothing else. If the environment (the sandbox Claude works in) already allows that host, adding the entry can remove access, such as by refusing `POST` requests or breaking client certificates. Name each method or port that must keep working in the entry's match fields. The Claude Tag API used to add entries is in beta and serves Claude Enterprise organizations only.